**`cma-dispatcher preflight` passed when we installed our Claude Managed Agents sandboxes. The dispatcher keeps verifying that stuff in the background, doesn't it?**

It does not. Nothing repeats those checks while the dispatcher runs. Run `preflight` again after any change to the Kubernetes cluster, its network plugin, the Agent Sandbox controller or the `cma-sandboxes` chart's settings. On `eks` or `generic`, from your own machine:

```sh
ANTHROPIC_ENVIRONMENT_KEY="$KEY" ANTHROPIC_ENVIRONMENT_ID="$ENV_ID" ANTHROPIC_BASE_URL="$BASE_URL" \
  cma-dispatcher preflight -namespace cma -skip-network-probe
```

GKE needs `-claim-mode direct -api-version auto` as well. Google upgrades the GKE Agent Sandbox add-on along with the cluster, so run the check there after every cluster upgrade.